An electrician at a foundry knows his crew worked on the same conveyor recently, but the exported maintenance file that Claude is reading shows nothing about it. He wants that work counted.

The `breakdown-diagnosis` skill of Claude for Manufacturing has three built-in mitigations for a stale export, used when no connector to a CMMS (maintenance management system) is live. The skill says any one of them recovers most of the value:

1. An on-demand export, which the technician can trigger before the run.
2. Work orders for that asset, pasted or uploaded.
3. A spoken description of recent work, given in conversation.

The third is the quickest for the electrician, who can simply tell Claude what the crew did. The skill counts a remark such as "We were in there last Tuesday for the same thing" as real evidence.